A colleague asks for a link to the detailed documentation of Claude Opus 5.6. The one to send is https://www.anthropic.com/document/claude-opus-5-6-sonnet-5-6-system-card. The `sonnet-5-6` part of that address is correct, because the document behind it also covers Claude Sonnet 5.6. On the "Model cards" page of the Claude Platform docs, it is listed as the Claude Opus 5.6 and Sonnet 5.6 System Card.